# How to Sign a Local PDF with the PDF Viewer Plugin

The PDF Viewer plugin, kept in Anthropic's GitHub repository anthropics/knowledge-work-plugins, includes a skill named `view-pdf`. The skill is a set of instructions that tells Claude how to work with a local PDF server, which renders documents in a live viewer. One of its workflows places a signature or initials on a page.

**Before starting.** The plugin runs on a local MCP server, and a local PDF can be opened when its path lies under the client's MCP roots. The `list_pdfs` tool, which takes no arguments, lists the available local PDFs and the allowed local directories.

**The four steps the skill gives Claude:**

1. Ask the user for the path of the signature or initials image.
2. Open the document with `display_pdf` and look through `formFields`, the list of fillable fields that it returns, for signature-type fields. Alternatively, ask the user which page and position to use.
3. Call `interact`, the tool for all follow-up actions, with `add_annotations` and `type: "image"` at the target coordinates.
4. Run `get_screenshot`, which captures the page as an image, to confirm the placement.

An annotation for step 3 could look like this, with an example path and coordinates:

```json
{
  "id": "signature-1",
  "type": "image",
  "page": 3,
  "imageUrl": "/path/to/signature.png",
  "x": 72,
  "y": 650
}
```

Coordinates are PDF points (1/72 inch) measured from the top-left corner.

**What the result is.** The skill attaches a disclaimer to this workflow: "This places a visual signature image. It is **not** a certified or cryptographic digital signature." The signed page shows a picture of the signature and nothing more than that.